**4,096 tokens on Claude Haiku 4.5**

With Claude Haiku 4.5, cached content has to add up to 4,096 tokens or more. Several smaller blocks and messages can reach that number together, because the total of everything being cached is what counts. Content that stays under it is processed without caching, and no error is returned. The number is Claude Haiku 4.5's minimum content length for prompt caching. That minimum is model-dependent, so 4,096 should not be assumed to hold for other Claude models.